**Q: A coworker pasted `agent_...` into our `session_id` variable. Same thing?**

They identify different objects. In Claude Managed Agents (beta, header `managed-agents-2026-04-01`), the prefix tells you which one you hold: an agent's ID starts with `agent_`, and a session's ID starts with `sesn_`.

The agent is what you define with a name, a model and tools through `client.beta.agents.create(...)` in Python, and `agent.id` gives you its ID. The session is created afterward for that agent and has its own ID. Calls such as `client.beta.sessions.events.send` and `client.beta.sessions.events.stream` take the session's ID, so the variable should look like this:

```python
session_id = "sesn_..."
```

Create a session for your coworker's agent and put that session's `sesn_` ID in the variable.